Quotation marks around an extracted value get in the way when the value is piped onward or read by a person. In the `ant` CLI a single flag removes them, whether the Claude API call succeeded or failed. An ID picked with `--transform id`, message text picked with `--transform 'content.0.text'`, and an error message picked with `--transform-error error.message` all print unquoted once `--raw-output` is added. For instance, `ant beta:agents retrieve --agent-id <id> --transform-error error.message --raw-output` shows `Agent not found.` below the 404 request line if no agent has that ID.